An at-will clause, which allows termination without cause or notice, has no legal meaning in an offer letter for a job outside the US. It may also clash with mandatory statutory terms, and an employee's lawyer who reads it can conclude that the employer didn't understand the jurisdiction. For those three reasons, Claude is told never to recommend adding such wording to a non-US letter by the hiring-review skill in the employment-legal plugin of Anthropic's claude-for-legal repository.